**Q: We're a small security team and not a Project Glasswing partner. I take it there's nothing here for us?**

That's mistaken. Anthropic says Claude Security, its open-source reference tools, and the practices emerging from Project Glasswing are available to all security teams. What is restricted is initial access to the Claude Mythos models, which goes through Project Glasswing. Glasswing partners are organizations that maintain critical infrastructure or software the world depends on, where a successful attack would be catastrophic. On its cybersecurity solutions page, Anthropic also said it was working toward steadily expanding access to Claude Mythos 5 through a trusted access program, and that it would share more soon.